After finishing setup, a startup's only DevOps engineer looks through the generated key files and wonders which ones can leave the server.

In the openshell-policy design of anthropics/claude-quickstarts, which runs Claude Managed Agents tools in NVIDIA OpenShell sandboxes, the directory `state/openshell/pki` contains the gateway CA key and the JWT signing key. The OpenShell gateway, the service that manages sandboxes and their policies, holds them. They can mint client certificates and forge a sandbox's identity, and therefore its log stream and its proposals, the requests an agent makes for network rules. They never reach any sandbox.

The CA key is the one to remove. Nothing needs it after this command has run:

```
make pki
```

The design therefore says to move the CA key off the host. That instruction names only the CA key, not the JWT signing key.